A release manager for a sports-statistics app plans to switch off review by Anthropic's staff in one workspace and run verification tests five minutes later. The company also has a second deployment through a cloud provider, and the plan lists the same step for it.

Both parts need adjusting. The setting is Anthropic Human Review, under which a small Anthropic team can review automated safety findings. On Claude Platform, an Organization Admin configures it for a workspace on the Data retention page (platform.claude.com/data-controls/retention); turning it off on Anthropic-managed storage relies on Enterprise Data Controls, which is in beta. A change can take up to 2 hours to apply, so the tests should wait that long.

On Claude Platform on AWS and Claude Models on Google Cloud (Anthropic managed), using Enterprise Frontier Safeguards is the only way to turn Anthropic Human Review off.